A claude.ai project that was upgraded from classic to the new projects experience on or before November 30, 2026, may be missing tags that the classic project had, and those tags might have to be added a second time. This is an exception to the usual behavior of project tags (beta API), in which the classic project's tags carry over to the upgraded project.